You've archived every workspace attached to an end customer's user profile, and the Claude API still returns a `400` on the delete. Read the error message and do what it says, since it may tell you how long to wait before trying again. Confirm also which workspace the request went through. An archived workspace takes no requests, so an unarchived one has to carry `DELETE /v1/user_profiles/{id}`.